The command `ant --debug beta:agents list` has three parts after the name of the `ant` CLI: the global flag `--debug`, the resource `beta:agents` and the action `list`. In this form the flag comes first, ahead of the resource and action. The command lists agents, which are a beta resource of the Claude API, and prints the HTTP request and response for that call to stderr with API keys redacted.

```bash
ant --debug beta:agents list
```